"Can we see how much the team used Claude Code last week?" asks the founder of a rooftop-solar monitoring service. Her lead engineer starts sketching a scheduled job that would pull the numbers over HTTP, then remembers that the company uses Claude Platform on AWS.

The programmatic option he had in mind is the Claude Code Analytics API, which returns daily aggregated usage metrics from `/v1/organizations/usage_report/claude_code`. It is available on the Claude API. Customers of Claude Platform on AWS take a different route and view Claude Code usage on the **Usage** page in the Claude Console instead.

So the engineer drops the scheduled job, opens the Claude Console, goes to the **Usage** page, and looks at the team's Claude Code usage there with the founder.